**Rolling out machine creation across Windows, macOS, and Linux computers**

A team on mixed platforms needs two versions of the Claude Desktop setting that creates remote machines: one for Windows, and one shared by macOS and Linux. Each names its program by full path in `command`. Delivery has to happen computer by computer, through the Claude Code MDM (mobile device management) policy or the managed settings file, such as `/Library/Application Support/ClaudeCode/managed-settings.json` on macOS. Server-managed settings won't work for this key, `sshHostCommands`, because Desktop doesn't honor it there.